**An agent that watches a whole desktop sounds like the last thing that could qualify for zero data retention. Is Claude's computer use tool excluded?**

It isn't excluded. The computer use tool is eligible for zero data retention (ZDR). The reason lies in its design: it is a client-side tool, so your application determines where computer use data goes and how it is kept, including screenshots and files.

Two qualifications apply. First, ZDR eligibility carries restrictions for Covered Models. Second, eligibility doesn't mean Anthropic never handles the content. The screenshot images and action requests included in an API call are still processed by Anthropic in real time, and their retention falls under the API and data retention policy.